A baseline list of elements may not match the law that controls a particular case, so a civil element chart should rest on a confirmed pattern instruction or statute. CACI, NYPJI and federal circuit pattern charges are examples of such instructions, and whichever authority controls is recorded on the `_elements` sheet of the chart. Claude is told to make this confirmation every time under the jurisdiction guardrail of `/claim-chart`, a skill in Anthropic's claude-for-legal repository.